Decide whether a conversation uses server-side fallback models before you create its thread. On the Claude API, a message thread (beta; a server-stored Messages API conversation that needs the `message-threads-2026-08-12` header) treats that choice as all or nothing: either every request carries the setting or no request does. What the setting contains may differ between turns. A loop that includes it on the create request and forgets it on the third continue request gets a 400 `thread_fingerprint_mismatch`, and so does one that introduces it late. The field in question is `fallbacks`.